After signing up through AWS, a developer at a podcast-transcript service opens the new account and finds none of the "staging" and "production" workspaces she built earlier. Her summarizer is still configured with the API key from the company's direct Anthropic account.

This is expected on Claude Platform on AWS, the Anthropic-operated Claude API accessed through an AWS account. Sign-up provisions a separate organization, and three things from a first-party Anthropic organization are left behind: API keys, workspaces and Claude Console settings.

She has two jobs. One is to create the workspaces she needs again inside the new organization. The other is to switch the summarizer to Claude Platform on AWS authentication, which means AWS credentials or an API key generated in the AWS Console in place of the old key.